`Result.ALLOW` and `Result.DENY`, nested in `BetaManagedAgentsUserToolConfirmationEventParams`, are the two answers an Anthropic Java SDK client can give to a paused Claude Managed Agents tool call. One of them goes into the builder's `result(...)`, while `toolUseId(...)` receives the `id()` of the tool-use event being answered. The finished confirmation is added to `EventSendParams` and sent through the beta session events service.

```java
var call = event.asAgentToolUse();
client.beta().sessions().events().send(session.id(), EventSendParams.builder()
    .addEvent(BetaManagedAgentsUserToolConfirmationEventParams.builder()
        .toolUseId(call.id())
        .result(BetaManagedAgentsUserToolConfirmationEventParams.Result.DENY)
        .build())
    .build());
```